**Surely the Managed Agents API lets an old `version` slide when my update wouldn't change anything? My payload is identical to what's stored.**

It doesn't. In Claude Managed Agents (beta), a `version` supplied with an agent update has to equal the agent's current version, and that condition holds regardless of the field values in the request. Suppose you read the agent at version 3, a colleague then sets a new system prompt and takes it to version 4, and you send that very same prompt with version 3. The request returns a 409 error, although every field matches the stored value. To recover, reread the agent to get its current version, then retry the update with that number.